**What `session.thread_status_idle` leaves open**

`session.thread_status_idle` says that a thread in a Claude Managed Agents (beta) multiagent session has gone idle, but the event name does not say why. The thread may be awaiting input, or it may have paused at the budget that all threads of the session share, reported as `stop_reason: budget_reached`. A client has to inspect `stop_reason` before reacting. The field is shaped like `session.status_idle.stop_reason`, its session-level counterpart.